**Q: When an AI model sounds really sure of itself, that means the answer is reliable, right?**

Not dependably. Claude Academy's course on AI capabilities and limitations describes the link between an AI model's stated confidence and its actual reliability as loosely calibrated. Calibration here means how closely the certainty a model expresses matches how dependable its answer really is, and that match is only rough. The looseness is one of the fingerprints left by fine-tuning, the training stage that uses human judgments about good responses to shape assistant behavior. The course says it shows up in every AI model, alongside sycophancy, verbosity and over-caution, so a confident tone alone doesn't establish that an answer is right.